A developer is writing a helper for the Anthropic SDK for Rust that relies on a feature still in beta. He plans to add a line to the docs telling users to switch the beta on themselves before calling it.

The Claude SDKs' shared rules, in the CLAUDE.md of anthropics/anthropic-sdk-rust, rule that out. Betas are named in the `anthropic-beta` header, which holds a comma-joined list. A method for a beta API adds that API's `anthropic-beta` value by default, joined with the caller's betas. A helper that needs a beta adds it the same way and doesn't ask the caller to add it. He drops the line from the docs and has the helper add its own value, joined with any betas that the caller has already set.